Hana maintains a compiler toolchain and has settled on one model for her work. She wants each Claude Code session to open on Sonnet 5, and she wants that model to run a step above its usual effort without her choosing it again each morning.

Two keys in her personal settings file, `~/.claude/settings.json`, cover this:

```json
{
  "model": "claude-sonnet-5",
  "modelSettings": {
    "claude-sonnet-5": { "effortLevel": "xhigh" }
  }
}
```

The `model` key starts every session on Sonnet 5. The `modelSettings` key holds options under a model's ID, and here `effortLevel` is set to `xhigh`, which runs Sonnet 5 above its default level of `high`. Because the file sits at `~/.claude/settings.json`, both choices apply to every project Hana opens. Any key she leaves out keeps its default.